**My allowlist read shows `any_address`. So our owners can always repair a bad write from home?**

Probably, but test it first. While a Claude IP allowlist is on, `enforcement.admin_access.type` in the Admin API (beta) response shows where the people who manage it, such as admins or owners, can open the settings page. `any_address` means from any address, if the page is available to your organization. Try it from outside the list before you rely on it. The other value, `listed_addresses_only`, allows the page only from an address on the list.

You have a second route: a credential that can replace the list can fix it from an address that is still listed. If neither works, contact Anthropic support at https://support.claude.com.